An off-the-shelf proxy guards a printing shop's job queue, and it can filter tokens on the subject field and nothing else. One rule keeps a quoting agent away from the queue. The shop is about to upgrade self-hosted Claude Managed Agents from release 0.17.0.

For upgrades from 0.17.0 or earlier, the `sub` claim of agent tokens has a different format in the new release, and a deny rule on the old format silently stops applying. The preferred fix is to match on `agent_id`, plus `iss` if the service trusts several issuers. Because this proxy must use `sub`, its rule should match both the current value and the new format, which ends with:

```text
/issuers/<tenant>/agent/<agent-id>
```

The `<tenant>` part is normally `default`, and `<agent-id>` is the quoting agent's ID.